A new sign-in appears in the Activity Feed or audit log export shortly after a Claude Enterprise member with a stolen device was signed out. That calls for a second round, as does the case where the person had been signing in to an app such as Claude Code. Let the member know first, because sessions they opened in the meantime will end too. After 5 minutes, resend the beta Admin API request `POST /v1/organizations/users/{user_id}/sign_out`, or repeat the **Sign out everywhere** action when sending it isn't possible.